**We've got two presenters sharing at once in our Zoom Video SDK for Web app, and I'd love to show both screens side by side. Is that possible, and how would I do it?**

It is possible from SDK version 2.2.10 onward, which supports multiple share views. Three methods on the media stream do the work. `getMaxRenderableShareViews()` gives the maximum number of share views that can be rendered, `getShareUserList()` lists the users who are sharing, and `attachShareView(sharer.userId)` returns an element for one sharer, which you append to a container. Loop over the list and attach each one:

```javascript
const maxViews = stream.getMaxRenderableShareViews();
const sharers = stream.getShareUserList();

for (const sharer of sharers) {
  const element = await stream.attachShareView(sharer.userId);
  document.getElementById('multi-share-container').appendChild(element);
}
```

The `stream` object is the one returned by `client.getMediaStream()`.